**Replacing the OAuth client on a live Claude connector**

A warehouse-inventory company has made a fresh OAuth client for its published Claude connector, and Ingrid, the platform engineer, plans to delete the old one the same afternoon. She shouldn't.

For a listing with Anthropic-held client credentials, where Anthropic holds a client that the developer created, Ingrid makes the change in the developer portal at claude.ai/directory/manage. She opens the listing's submission detail page, goes to **Connection & authentication**, and clicks **Edit authentication** or **Author authentication**, whichever the section shows.

Because the listing is published, a new client ID waits for a reviewer. Ingrid also needs to keep the old client working on her authorization server, since the people who connected earlier signed in with it.